`redirectPort` is an integer attribute of `bootstrapOidc`, the OpenID Connect key for the bootstrap sign-in in Claude Desktop on 3P. It fixes the loopback port for the sign-in redirect; unset, the app uses a free port each time. Leave it unset for Entra ID, which accepts any loopback port, and set it for a provider that requires an exact port match, such as Okta. Register `http://127.0.0.1:<port>/callback` there, or `http://localhost:<port>/callback` if `redirectHost` is `localhost`. Choose `localhost` only if the registered redirect URI specifies it. The values below are examples.

```json
{ "clientId": "example-client-id", "issuer": "https://idp.example.com", "redirectPort": 8765 }
```